A cosmetics brand organises its work as one project per product launch, and the launch manager wants to see only the cloud sessions for the spring range. The developer's first attempts all return 400.

The Compliance API on Claude Platform filters remote (cloud) sessions with `project_ids[]`, under strict conditions:

```text
GET /v1/compliance/apps/sessions/remote?organization_ids[]={organization_id}&project_ids[]={project_id}
```

| Rule | Message when it is broken |
| --- | --- |
| Exactly one organization | `project_ids[] requires exactly one organization_ids[] value.` |
| No user filter | `project_ids[] cannot be combined with user_ids[].` |
| Valid IDs only | `project_ids[] holds a value that is not a valid project id.` |
| No classic projects | `project_ids[] does not take this kind of project yet. Each session names its project in claude_project_id.` |

Each is an `invalid_request_error`. Only IDs of projects in the new projects experience are accepted, and the named projects together may hold at most 5,000 sessions.